Can your HTTP client sign requests with AWS credentials? If it can, sign them, since AWS recommends temporary AWS credentials whenever possible for calls like those to Claude in Amazon Bedrock (`bedrock-mantle`). If it can't, there is a fallback that needs no signature. That fallback sits last among the three authentication paths, after the Bedrock service role and IAM assumed roles. It is a bearer token, which AWS names an Amazon Bedrock API key.